The manual streaming tool loop in Python

A manual streaming tool loop is one the developer writes around `client.messages.stream(...)` in the Claude API's Python SDK. It is meant only for applications that are not using the beta tool runner, `client.beta.messages.tool_runner(...)`, and need per-token streaming with tools. Every user-defined tool in this pattern carries `eager_input_streaming: True` in its definition.

```python
tools = [{
    "name": "write_file",
    "description": "Write text to a file at the given path",
    "eager_input_streaming": True,
    "input_schema": {
        "type": "object",
        "properties": {"path": {"type": "string"}, "contents": {"type": "string"}},
        "required": ["path", "contents"],
    },
}]
```